**Q: Same three hiccups in every run of my Claude computer use agent, and I know its jobs ahead of time. Where should that knowledge live?**

Write it into the system prompt. When a clear set of issues keeps recurring, or you know in advance which tasks Claude has to complete, give explicit tips or instructions for them there.

The system prompt is also where you ask for a closing screenshot on each batch action, meaning several `computer_toolset_20260801` calls made in one turn. A suitable instruction is:

```text
End each group of actions with a screenshot so you can verify the result before continuing.
```

The Claude API combines your `system` text with the computer use prompt that it generates.